# Questions and Answers: When a Failed Prefix Check Returns No Error

**What is the prefix check, and which Claude models run it?**
It tests whether `system`, `tools`, or earlier messages changed after Claude produced a thinking block that you send back. It runs on the Claude API and some cloud platforms, on the models with preserved thinking: Claude Fable 5.2 and 5.1, Claude Mythos 5.2 and 5.1, Claude Opus 5.6 and 5.5, Claude Sonnet 5.6 and 5.5, and Claude Haiku 5.5.

**My app edits its system prompt mid-conversation on Claude Haiku 5.5 and sees no error. Did the check pass?**
Silence doesn't show that. With `prefix_mismatch_behavior` unset, Claude Haiku 5.5, Claude Sonnet 5.5, Claude Opus 5.5, and Claude Fable 5.1 can respond to a failure with a 400 error or with no error at all.

**What happens in the silent case?**
The failing blocks go to the model like the rest of the input, and you pay for them. These four models then work from reasoning about content that has changed since it was written.

**Why might two AWS accounts get different results from the same request?**
For these four models on Amazon Bedrock, the error applies to accounts that first used any Claude model on Bedrock on or after August 31, 2026. An account that began before that date can get either case. Claude Models on Google Cloud (Google managed) applies the same cutoff to the date a Google Cloud project first used Claude there.

**What must my code do?**
If it isn't append-only (leaving earlier content untouched and adding updates at the end) and doesn't set `prefix_mismatch_behavior`, it has to cover both behaviors. Catch the 400 error, and also watch for failing thinking blocks that got through to Claude.